**Vylo: a meeting-memory product connected to Claude**

Vylo is a meeting-memory product listed in the Claude marketplace, at claude.com/marketplace/plugins/vylo, under the tagline "Your meeting memory". According to its listing, Vylo records a user's meetings and writes clean English notes, and it does this across 18+ Indian languages.

The recording and the note-writing are Vylo's work. Claude comes in once the user connects the two, and the listing offers an "Add to Claude" link. The purpose of the connection is to let users ask Claude about their own conversations. The listing names three kinds of question:

1. What was said.
2. What the user agreed to.
3. What the user still owes someone.

The first kind concerns the content of a conversation. The second concerns the user's own agreements, and the third concerns the things that the user has yet to deliver to another person.

One limit applies to the whole connection: it is read-only. In the listing's words, "Claude can see your meetings, summaries and transcripts, and can change nothing." Three kinds of material are therefore visible to Claude through Vylo, namely meetings, summaries and transcripts, and none of them can be altered by Claude. A user can ask Claude about a past meeting, but cannot have Claude edit that meeting's summary or transcript in Vylo.